A developer named Yusuf is setting up an AI assistant for a moving company. The dispatcher wants to look back at earlier phone conversations, and Yusuf needs to know which tools the assistant would have for that.

In Inkbox, the Claude marketplace plugin that gives an assistant its own email address and phone number, three tools concern calls:

```
inkbox_calls_list
inkbox_call_get
inkbox_call_transcript_list
```

The listing also includes one more tool outside the call, contact and email groups:

```
inkbox_channel_status_get
```

No tool in the list places, answers or ends a call. This matches the Inkbox listing's note that voice is not part of the connector and that calls are read-only. The dispatcher can ask the assistant to review the history and text transcripts of calls that already took place.